Seconds or minutes? That is the question to ask about each custom tool before deciding how to answer Claude's calls to it on the Claude Messages API. A quick lookup that is done in seconds is more simply answered with an ordinary result, which avoids the additional request and response that late delivery usually brings. A job on another system that runs for minutes, like a test run or a build, is the case for async tools, where the call is marked `status: "running"` and completed later.